**Some of our board actions have to be taken at a meeting, not by signed consent. Will the claude-for-legal written-consent skill raise that early?**

Yes, provided the limit is recorded in your practice profile. The written-consent skill in the corporate-legal plugin reads the written-consent scope from `~/.claude/plugins/config/claude-for-legal/corporate-legal/CLAUDE.md`. If that scope says certain actions require a meeting rather than a consent, the skill tells Claude to "flag it now". The check belongs to Step 1, the intake step, and comes at the point where Claude asks whether the full board or a specific committee will sign. That puts the flag ahead of the precedent search and the drafting.